**`--permission-mode dontAsk` means "approve everything without asking", right? I want to be sure before I put it in CI.**

It works the other way around. When you pass `--permission-mode dontAsk` to a non-interactive Claude Code run (`claude -p`), any call that would normally raise a permission prompt gets denied. That behavior suits locked-down CI runs.

Two exceptions are worth knowing. A mod you have installed can still approve some of the calls that `dontAsk` would deny, so check your mods if you depend on the lockdown. Also, your `--allowedTools` entries keep working for most of the calls they cover, but some of those calls are denied anyway.

```bash
claude -p "Find and fix the bug in auth.py" --permission-mode dontAsk --allowedTools "Read,Edit"
```